**Q: We plan to turn on the Resumable Messages beta for an agent that uses Claude's web search tool. Can the existing `pause_turn` code stay as it is?**

Change it first. The usual handling of `pause_turn`, the Claude Messages API stop reason for a server-tool loop at its iteration limit, is to add the response's content as an assistant message and resend. Resumable Messages, a beta feature under which one turn can span several requests, works differently: you continue a paused response with its resumption token. If the continuation request enables Resumable Messages but carries no token, the API can reject it with a 400 error. Review your handling of `max_tokens`, `tool_use`, `refusal` and `model_context_window_exceeded` as well, since the feature has its own steps for those.